"Intuition Pumps for Scientific Problem Ideation" is a reference file in the scientific-problem-selection skill of the Bio-Research plugin, which Anthropic publishes in its knowledge-work-plugins GitHub repository. The file, stored at `bio-research/skills/scientific-problem-selection/references/01-intuition-pumps.md`, helps scientists generate high-quality research ideas in two ways. It supplies systematic prompts, which it calls "intuition pumps", and it identifies common traps that researchers fall into during ideation.